An account that's already in use by a second Anthropic organization of yours needs a word with your account team before you link it in the Verification Portal. For example, you might want to link an AWS account from the organization that's applying for a program, while the same account is used by the organization behind Claude Platform on AWS. The organization behind Claude Models on Google Cloud (Anthropic managed) is another example of this situation.